**One connection across four sign-ins: a timeline**

Maya uses a note-taking app that lets people log in through signing in with Claude, a Beta Service whose endpoints, parameters and behavior can still change. The app asks only for sign-in scopes. The timeline follows her sign-in connection, the lasting link between the app and her Claude account.

*Monday.* Maya signs in and does not approve offline access, the permission that lets an app keep its access afterward. Anthropic creates no connection.

*Tuesday.* She signs in again and this time approves offline access. Anthropic makes a connection, `ocon_01HV9Z`. The tokens issued today belong to it, and so will the tokens from each refresh that follows. Maya owns the connection personally; no organization does. It is also the only one she can have with this app.

*Two weeks later.* A third sign-in, again with offline access, carries different scopes. The ID is still `ocon_01HV9Z`. The connection takes on the new scopes, and the tokens issued before this sign-in end. Had she skipped offline access here, both the connection and its tokens would have stayed exactly as they were.

*Next month.* Maya unlinks the app on claude.ai. The developer could have ended the link as well, through the revocation endpoint or in the Claude Console. Whichever route is used, `ocon_01HV9Z` cannot be restored.

*A day after that.* She changes her mind, signs in and approves offline access. Nothing stops her, since an unlink blocks nobody. The result is a new connection, while the `sub` claim that identifies her in the ID token is the same value as before. If the app had wanted her kept out, its own code would have needed to block that `sub`.